A developer who sends Claude's thinking blocks back and keeps recent turns after an API-written summary needs that thinking to remain valid once the older messages are gone. Claude Platform covers this case through the Messages API, which is the interface used on all supported platforms. Only select Claude models offer it, and it's still in beta. The capability is called compaction with preserved thinking.